**Questions and answers: doubt and closure in `/ip-legal:cease-desist`**

These answers concern the cease-and-desist (C&D) skill in the ip-legal plugin of Anthropic's claude-for-legal repository, which drafts outgoing letters in send mode and triages incoming ones in receive mode.

*What is Claude told to do when it cannot tell whether two marks are confusingly similar?*
It is to flag the question for attorney review, lay out the factors that cut both ways, and note the uncertainty. The skill rules out silently deciding that things are fine.

*Does that rule cover anything besides trademark confusion?*
Yes. It also applies to doubt about whether there is infringement, whether a work is substantially similar, whether a claim is colorable, and whether sending is safe. The skill ties the rule to `## Decision posture on subjective legal calls` in the practice profile, the plugin's configuration file for the user's practice.

*Why does the skill prefer raising doubt?*
Its justification contrasts two doors. It calls sending a C&D on an assumption "a one-way door" and surfacing doubt "a two-way door."

*What happens when the confirmed outcome is to ignore an incoming letter?*
The skill still assigns work. Claude is to log the decision in the matter history, issue or confirm the legal hold, and close the triage record.

*Is complying with the letter handled differently?*
No. The skill groups complying and ignoring together, so a decision to comply also gets a history entry, a legal hold that is issued or confirmed, and a closed triage record.